**Two AWS-related platforms, one with different MCP setup**

Both Amazon Bedrock and Claude Platform on AWS let a Claude Managed Agents agent use Model Context Protocol (MCP) servers, as do the Claude API and Claude Models on Google Cloud (Anthropic managed). Support is in beta on all four. Amazon Bedrock needs extra attention: there, AgentCore Gateways stand in for server URLs, and MCP tools start from another default permission policy. The feature in question is the Managed Agents MCP connector.